**What does "hybrid search" mean in RAG?**

Hybrid search means sending the user's question to two retrieval systems at once and merging what they return. One system is semantic search, which uses embeddings to find conceptually related content. The other is lexical search, which finds exact term matches through classic text search. The two run in parallel, so neither is a fallback that waits for the other to fail, and the merged results draw on both approaches for better accuracy. Anthropic's Claude Academy course "Building with the Claude API" teaches this strategy for RAG pipelines, with the BM25 algorithm handling the lexical half.